Suppose an email or chat message supplies a client ID for connecting your Azure Key Vault to Claude. Don't use it. During customer-managed encryption key (CMEK) setup, the single client ID to grant access to is `8635ae1a-3e5d-44e8-a4ed-e0f614466f87`. It belongs to Anthropic's multitenant application, which appears in Microsoft Entra enterprise applications as `anthropic-cmek-client-us` and makes no request for Microsoft Graph permissions.